`zoom-meeting-sdk-windows` is a skill in the Zoom plugin, a partner-built Claude plugin kept in Anthropic's `knowledge-work-plugins` repository on GitHub. Its file is `partner-built/zoom-plugin/skills/meeting-sdk/windows/SKILL.md`. The skill's subject is the Zoom Meeting SDK for Windows, Zoom's native C++ kit for embedding meetings in Windows desktop applications. Among the topics it includes are the SDK's architecture patterns and the handling of the Windows message loop.